Anthropic's on-demand webinar "From Claude Code to an AI-native SDLC" starts from a premise about the software development lifecycle (SDLC): an organization's engineers may already use Claude Code, and the faster code they produce still has to wait. The webinar names three things it waits on, which are review queues, change boards and release windows. The description of the session puts it this way: "faster code still waits on review queues, change boards and release windows."